A product researcher is writing a memo on how people use spoken AI assistants and wants to know whether they ask only short things or hold longer working conversations. Anthropic offered its own observation when it updated voice mode in the Claude apps on July 23, 2026. According to Anthropic, it had added hands-free conversation to voice mode earlier in 2026, and afterward people started using the feature for more than quick questions. They began working through real business problems across longer sessions, out loud instead of in text. Anthropic gave this shift as background for the update: voice mode had run only on Claude Haiku, chosen for speed, and the update added Claude Opus and Claude Sonnet. In her memo, the researcher should attribute the usage pattern to Anthropic.